`client.organization.api_keys.update()` renames or deactivates an API key through the Claude Admin API in the Python SDK. The key's ID, which starts with `apikey_`, is the positional argument. The `name` keyword sets a new name, and `status="inactive"` deactivates the key. The call returns the key with its `id`, `name`, and `status`.

```python
client = anthropic.Anthropic()

api_key = client.organization.api_keys.update(
    "apikey_01Rj2N8SVvo6BePZj99NhmiT", status="inactive", name="New Key Name"
)

print(f"id: {api_key.id}")
print(f"name: {api_key.name}")
print(f"status: {api_key.status}")
```